A platform engineer at a ride-sharing startup is setting up an agent on company infrastructure to triage crash logs. The programs that execute the agent's commands need a credential before they can ask the server for work, and she can't tell what issues one.

Self-hosted Claude Managed Agents has an admin CLI for this, `cma-server-admin`. It creates environments and their environment keys. An environment key is held by workers that poll the server (workers being the programs that run the agent's shell and file tools), and it authenticates access to one environment's work queue and that environment's sessions.

The tool runs on Linux, both x86-64 and Arm, and on macOS on Apple silicon. The engineer can use `cma-server-admin` from her Apple silicon Mac or from a Linux host, then give the resulting key to her workers.